**`address_book_custom_field` scopes**

`address_book_custom_field` is the scope resource for custom fields in Zoom Contact Center address books. In the Zoom plugin's granular OAuth scopes reference it has no separate list scope. The `read` scope covers getting a custom field, listing an address book's custom fields and listing a contact's custom fields, while `write`, `update` and `delete` cover creating, updating and deleting a field:

```
contact_center:read:address_book_custom_field:admin
contact_center:write:address_book_custom_field:admin
contact_center:update:address_book_custom_field:admin
contact_center:delete:address_book_custom_field:admin
```